**Q: I've been reviewing permissions in the anthropics/financial-services cookbooks. My reading is that in `market-researcher`, the worker that can write files never handles the third-party reports and has no data connectors. Correct?**

That reading is correct. In the `market-researcher` managed-agent template, `note-writer` is the Write-holder, the tier that holds the `Write` tool. Its tools are `Read`, `Write` and `Edit`. It has no connectors, and it does not touch untrusted documents such as third-party reports and issuer materials.

The other two tiers have neither `Write` nor `Edit`. `sector-reader`, which reads the untrusted documents, has only `Read` and `Grep`. `comps-spreader` and the orchestrator have `Read`, `Grep`, `Glob` and `Agent`, plus the read-only CapIQ and FactSet connectors.